Wen is designing a Claude plugin for a marketing agency where account managers use Chat, operations staff use Cowork, and developers use Claude Code. She is about to build the whole thing around one component that worked well when she tried it in her terminal.

She should pause before locking that in. A plugin is a package people add once and use across Claude's surfaces, and it can hold an MCP connector, skills, an MCP App, commands, and agents. Chat, Cowork, and Claude Code each load different parts of it, so a success in one surface says little about the others.

The check belongs at the first step, while laying out the folder and manifest: look up plugin feature support across platforms before committing to a design. Later, Wen should test on claude.ai, Cowork, and Claude Code.